# Worked Example: Routing "Python functions" with the Claude API

This example traces one request through a video script generator that uses a routing workflow, a pattern in which a request is first categorized and then processed by a pipeline dedicated to its category.

**The input arrives.** A user enters "Python functions" as a video topic. The text goes first to the router, the component that decides where a request belongs. The router makes that decision with an initial call to Claude.

**Step one: categorization.** The server builds a prompt that holds the topic in `<topic>` tags and the predefined genres in `<categories>` tags, and sends it to Claude as a user message:

```
Categorize the topic of a video into one of the listed categories:
<topic>Python functions</topic>

<categories>
- Educational
- Entertainment
- Comedy
- Personal vlog
- Reviews
- Storytelling
</categories>
```

The assistant message that comes back in this example is one word:

```
Educational
```

No script has been written at this point. The first call has produced only a label.

**Step two: specialized processing.** The label tells the router which one of its processing pipelines should receive the input. Here the result selects the educational prompt template, so the server sends Claude the educational prompt about Python functions, and the reply to this second call is the script content.

The request therefore involves two calls to Claude with two separate jobs. The first classifies the topic into one of the listed genres, and the second generates the video script from the template that the classification selected.